**I assumed the `page` parameter takes a number, so I was going to loop page=1, page=2 over our federation issuers. Is that how it works?**

It isn't a page number. The Claude API's List Federation Issuers endpoint (`GET /v1/organizations/federation_issuers`) uses cursor pagination. Each response includes `next_page`, an opaque cursor, meaning a string that you pass back unchanged without interpreting it.

Make the first request without `page`. If the response's `next_page` holds a string, send that value as the optional `page` query parameter to fetch the following page. Repeat until `next_page` comes back as null, which signals that no more results remain. Each of these calls needs an OAuth access token with the `org:admin` scope, since Admin API keys are not accepted.